"Lock it down first, add the helpers later" was the plan for a comic shop's inventory agent. The developer forbade improvised helpers everywhere, left the helper lists empty, and got a 400 back.

Claude Managed Agents (beta) rejects that combination in two places within a `multiagent_20261001` block:

- `workflows.inline_agents` is `{"type": "disabled"}` and `workflows.predefined_agents` contains no agent. This member governs dynamic workflows, the programs that run many agents in phases.
- `subagents.inline_agents` is `{"type": "disabled"}` and `subagents.predefined_agents`, the roster for direct delegation, contains no agent.

Each setting is paired with its own list, so an agent on the roster doesn't count toward the workflow list. The developer can create the helpers first and list at least one under each locked member. Alternatively, `inline_agents` can stay at its default, `{"type": "enabled"}`, until the helpers exist.